**`user.tool_result` and `session.files_synced` as a polling filter**

`user.tool_result` and `session.files_synced` are the two event types that a client filters on to learn whether a self-hosted Claude Managed Agents server has copied a turn's outputs. Listing the session's events with `order="desc"` and `limit=1` returns only the newest match. The client repeats the request until that match is `session.files_synced` in place of the last tool result. Cap the loop, for example at 5 minutes, because a turn that changed no outputs sends no sync event. The event is in preview and requires the `self-hosted-files-2026-12-09` beta.